A parking-garage support bot routes every call for a given operator through that operator's own Claude Platform workspace. The habit causes trouble on the operator's last day. The workspace has just been shut down, and the final call that removes the operator's record is queued to go through it.

Archiving a workspace stops all requests through it, and the step is irreversible. That includes `DELETE /v1/user_profiles/{id}`, the Claude API call that deletes a user profile, the record kept for one end customer. Yet a profile attached to a workspace can't be deleted until that workspace is archived.

The way through is to send the delete via another workspace that isn't archived. If the API answers with a `400`, follow its message, which can give a time to wait before you retry.